**Q: I just joined a team with an old codebase and hardly anything written down, and honestly I'm lost. Can AI coding tools help with the missing docs?**

That is one of the uses Anthropic's Code Modernization Playbook describes under knowledge preservation. The playbook says that Claude Code and other agentic coding tools can generate documentation by running a single command or text prompt. The purpose it gives fits your situation closely: the resulting documentation supplies new developers with the context they need to understand systems and maintain them effectively. The playbook does not limit the claim to Claude Code, since it credits agentic coding tools in general with this ability.